An e-learning company wants its admin console to show readable stage names while an agent checks a course library. The stage events carry only IDs like `wrph_01Kd3a1f3`.

In Claude Managed Agents (beta), a workflow run (one background execution of a program that runs many agents) lists its phases, with names, in `workflow_run.created`. Store them there, and track open runs in a second map. In the Python SDK, reading from the session's open event `stream`:

```python
open_runs, phase_names = {}, {}
for event in stream:
    match event.type:
        case "workflow_run.created":
            open_runs[event.workflow_run_id] = event.name
            for phase in event.phases:
                phase_names[event.workflow_run_id, phase.id] = phase.name
        case "workflow_run.phase_started":
            phase_id = event.workflow_run_phase_id
            key = (event.workflow_run_id, phase_id)
            print(phase_names.get(key, phase_id))
        case "workflow_run.status_ended":
            name = open_runs.pop(event.workflow_run_id, event.workflow_run_id)
            print(name, event.result.type)
```

The lookup falls back to the ID because the API doesn't guarantee that `workflow_run_phase_id` matches an `id` in `phases`.